**Board call in an hour: is there a faster way than cloning spreadsheet tabs?**

*I run a nonprofit and every "what if" means duplicating a tab, changing numbers and flipping back and forth. I only need to know which outcome hurts most. Can Claude help with that?*

Yes, directly in a chat in the Claude app. Write out how your budget splits and name the thing that might change, such as a grant you could lose. Claude draws the scenarios as stacked bar charts next to each other, with a toggle that switches between dollar amounts and percentages. You skip the clone-adjust-compare loop and see the futures together, which is usually what you want before a board call: a quick look at which one is most painful.